**How the IP allowlist is enforced in Claude Enterprise**

IP allowlisting, available only on Claude Enterprise plans, is enforced on each request. Once it is enabled, Anthropic validates the source IP address of every authenticated request against the allowlist configured for the organization, which is its list of approved addresses. A request from an IP address that hasn't been added to the allowlist is blocked.